**Reviewing a colleague's Inference hooks dispatcher. What edge cases should I look for in the event routing?**

First, check that it branches on the top-level `type` field of the JSON body, which is how an AI security server (your verdict-returning HTTPS service, available to Claude Enterprise organizations) tells the events apart. The three values are `"prompt"`, `"tool_call"` and `"file"`.

Then look for two faulty assumptions. One is that every kind of frame will show up. An organization can receive some frames and not others: tool call frames depend on **Validate tool calls** and file frames on **Check files**. Logic that needs all three kinds is fragile. The other is that the list is closed. A `type` value the code doesn't recognize has to be handled gracefully, so there should be a fallback branch that doesn't crash the handler.